Lucía teaches a coding class on lab computers whose software hasn't been refreshed in a while. One learner keeps seeing `Login expired · Please run /login` in Claude Code, follows the instruction, and still can't get to work.

On an old version, that message can hide a different cause. Before v2.1.235, Claude Code reported a held account, meaning a suspended Claude account, as `Login expired · Please run /login`. The recovery steps for an expired login can't clear a hold, since the hold is on the account.

Lucía should check whether the lab machines run a version older than v2.1.235. From v2.1.235, Claude Code says `Your account is on hold` and includes the link https://claude.ai/restricted, where the learner can view the hold's details or appeal it.